**Teammate says the orchestration mode example is "just a demo script," so it's harmless to run on my laptop. What can its shell commands actually touch?**

Anything your own process can touch. Anthropic's Python orchestration mode example for the Claude API, which lets a main agent fan work out to parallel subagents, executes bash tool calls locally through a function named `run_bash`. That handler has no sandbox. Whatever command the model (`claude-opus-5-6` in the example) requests is run with the permissions of the process that launched the script, so starting it from your account hands those commands your account's access. The function's docstring says so directly:

```python
"""Run a shell command and return (output, is_error). No sandbox: example code only."""
```